Each day an on-call engineer opens the service dashboards over breakfast and types a brief health note into the team's Slack channel. When she is away, the note simply doesn't appear.

Claude Tag can run this as a routine, which is a scheduled job that Claude runs in a Slack channel. The starter prompt for watching monitors is:

```text
every morning at 7, check the dashboards and post one line per service
```

The prompt names the schedule, what to check, and the shape of the post, one line for each service. Schedules are channel state and a teammate may already have created one, so she can first ask `@Claude what routines do you have set up in this channel?` to avoid a duplicate. Any channel member can disable a scheduled job later.